**With oldest-first ordering on the Activity Feed, does `after_id` take me to older or newer attestation events? And what else goes on each page request?**

Newer. When `order=asc` is set, passing the previous page's `last_id` as `after_id` returns the next page of newer Security posture activities from the Compliance API.

Everything else in the query stays fixed for the whole run. Compute `created_at.gte` once when the run starts, in UTC and URL-encoded, and reuse that value. Every page request carries the same filters, including `activity_types[]=org_security_control_attestation_updated`, and the same `order`. The only difference between pages is the cursor:

```text
GET /v1/compliance/activities?{query}&after_id={cursor}
```